Should the scoring step of a code-review bot run in Managed Agents or as a direct call? The bot must return a verdict, a severity and a file path in a fixed JSON shape, since a script posts the result to each pull request.

A fixed shape calls for structured outputs, which make Claude's response follow a schema, and they are not available in Managed Agents. The scoring step belongs on the Messages API (`/v1/messages`), with the schema in `output_config.format`.

Model choice stays open there, because structured outputs are available on every model, including `claude-opus-5-6` and `claude-haiku-5-5`. Hosting is flexible too. The Messages API supports the feature on the Claude API, Amazon Bedrock, Amazon Bedrock (bedrock-runtime), Claude Platform on AWS, Claude Models on Google Cloud in both Anthropic managed and Google managed forms, and Microsoft Foundry.